Workspace limits on the Claude API are user-configurable: the organization sets them itself on its workspaces. They are a separate layer from the service-configured limits, which the API enforces on the organization as a whole. An organization therefore has limits that the service applies at the organization level and, optionally, limits that it adds at the workspace level.